The shopping agent in Anthropic's commerce blueprint handles customer service as well as product search. It answers questions such as where an order is, how to return or exchange an item, and what the refund policy says. The answers come in the same conversation, instead of the customer being sent to a support page.